The `effort` parameter is an optional Claude API setting that trades response quality against speed and cost on Claude Haiku 5.5. It is the better tool for that tradeoff than switching thinking off. Disabling thinking remains possible, but only at `high` effort or below, using this setting:

```
thinking: {"type": "disabled"}
```

Without that setting, Claude Haiku 5.5 uses adaptive thinking, its default mode, in which the model determines when and how much to think.